**Q: Reviewing a PR that strips the effort setting out of our Claude Messages API calls. What level will each model fall back to?**

That depends on the model. In the Messages API, a request without `output_config.effort` runs at the model's default level. Claude Opus 5.6, Claude Opus 5.5, Claude Sonnet 5.6 and Claude Haiku 5.5 default to `medium`. Every other model that supports the effort parameter defaults to `high`.

Removing the line is a no-op only where the old value matched the default, because sending a model's default explicitly behaves exactly like omitting it. Deleting `"effort": "medium"` from a Claude Opus 5.5 call changes nothing. Deleting `"effort": "high"` from that same call drops it to `medium`.